# Questions and Answers: Launch Recipes for `/run` and `/verify` in Claude Code

`/run` and `/verify` are bundled Claude Code skills that check changes against your running app. A recipe is a recorded skill that describes how to build and launch that app.

**Do I need a recipe before using them?**
No. Both work without setup. They infer how to launch from the project type (CLI, server, TUI, browser-driven) and from your README, `package.json` or `Makefile`.

**When does inference fall short?**
It becomes unreliable when a project needs anything beyond a standard launch, such as a database, an env file, a graphical session or a multi-step build.

**How do I record a recipe deliberately?**
Run `/run-skill-generator` once per project. Starting from a clean environment, it gets the app running, captures the install commands, env vars and launch script that worked, and commits them as a per-project skill at `.claude/skills/run-<name>/`. `/run`, `/verify` and any other agent in the repo then follow it. Run it again if the build or launch process changes.

**Why did `.claude/skills/verify/SKILL.md` appear in my repo?**
`/verify` wrote it. When the skill has to build and drive your app with no recorded recipe, it saves what worked so that later runs and other agents follow the same steps. The file goes at the repo root, or in the touched package directory in a monorepo. A recorded skill at the repo root replaces the bundled `/verify`.

**Will committing that file produce noisy diffs?**
It will not change every session. Claude edits the file only when it steered a run wrong, for example through a failed command or a missing step.